Three colleagues at a small travel agency ask the same thing in different situations. One is fixing a booking form that is open in front of her. Another is gathering hotel details as one stage of a long report. The third is building the agency's new website and wants it tested.

Anthropic offers three ways into the Claude in Chrome extension, and each matches one of them. The side panel is for when the work is on the page in front of the user and nothing else needs to be open, which suits the first colleague. Claude Cowork is for when the browser is one step in a longer job, as with the report. Claude Code is for when the user is building the site being tested, so the developer reaches Claude in Chrome from there.